The `baa_confirmation_required` response tells a platform to change approach while turning on Enterprise Frontier Safeguards (EFS). It can be returned by the Admin API request that attaches a customer's bucket to a workspace already linked to that customer's user profile. On receiving it, the platform creates a new linked workspace in the Claude Console instead of continuing with the existing one.